**Making changed history fail visibly**

A team wants Claude Sonnet 5.5 never to work from thinking about content that has since been edited. By default, that model might accept a request whose thinking blocks fail the prefix check, the Claude API's comparison of `system`, `tools`, and earlier messages against what preceded each block. The team prefers a rejection that its code can catch, with the first invalid block identified in a 400 error. To get it, each request carries the beta header `thinking-binding-controls-2026-08-01` and sets `thinking.block_binding.prefix_mismatch_behavior` to `"error"`.